Before a board meeting, Yuki, the founder of a growing software firm, needs something concrete to present about who reports to whom, what new staff will cost and whom to bring on first. She also worries that only one engineer understands billing.

The org-planning skill in the human-resources plugin, from Anthropic's knowledge-work-plugins repository, defines outputs that match these needs. It tells Claude to produce org charts, which are text-based, along with headcount plans that include cost modeling and sequenced hiring roadmaps that put hires in order.

The skill also tells Claude to flag structural issues, and it names two examples: single points of failure and excessive management overhead. The lone billing engineer is a single point of failure of the kind it names. Asking for a "headcount plan", one of the skill's trigger phrases, is a way for Yuki to begin.